**Message thread storage is best-effort and brief**

A message thread (beta) gives a Claude Messages API conversation temporary, best-effort storage on the server. It expires 5 minutes after its last request, and every response that the API stores starts those 5 minutes over. Deletion follows no more than 1 hour after the thread's last use. An attempt to continue an expired thread returns a 404 with `thread_not_found`, and the application recovers by sending its own full copy of the conversation in a new create request.